**Worked Example: Reading Documents with mcp-server-fhir**

An agent connected to a sandbox FHIR server through mcp-server-fhir, the experimental connector in the `healthcare` plugin, needs the documents of a test patient. It finds the patient with `search_patients` and lists documents with `search_document_references`. Both are read tools annotated `readOnlyHint`, a group that also holds `status()`, `capability()`, `get_patient`, `search_conditions`, `search_observations`, `search_medication_requests`, `search_allergies`, `get_document_content`, `search_resource(type, params)` and `read_resource(type, id)`.

The first document is an RTF note. `get_document_content` follows `attachment.url` to `Binary/{id}`, on the same origin only, and decodes the note in-process, as it does for plain text, markdown, HTML/XHTML and the narrative sections of XML/C-CDA. The result has this shape:

```
{id, content_type, text, untrusted: true}
```

RTF decoding is a minimal group-aware strip with cp1252, `\uN` and `\bin` handling. Note bodies decode well, but if this one held nested tables or fields it would degrade to plain text.

The second document is a PDF, and the tool returns:

```
{text: null, reason: "binary_not_extracted"}
```

DOCX files, images and a CDA wrapping a base64 body give the same answer. The agent then calls `save_document_for_extraction(doc_ref_id)`, which prompts because it lacks `readOnlyHint`. The tool writes the attachment to a server-chosen tmpdir file (mode 0600) and returns the path. The plugin's `doc-extract` skill, OCR included, processes the file, and the caller deletes it afterward. Saving accepts any content type; unknown ones get a magic-byte-sniffed or subtype-derived extension.

A third document exists in both text and binary renditions. `get_document_content` selects the text one, and `save_document_for_extraction` selects the binary one.